**Q: I'd love for everyone to get the Zoom AI summary automatically after our calls. I can fetch it the moment `meeting.ended` fires, right?**

A: Not immediately, because summaries need processing time. The post-meeting summary pipeline in the partner-built Zoom plugin's AI Companion Integration guide (anthropics/knowledge-work-plugins) listens for the `meeting.ended` webhook and then waits. Its example delays 60000 ms, with comments that processing time varies and that a webhook can be used instead. It then fetches the summary by the meeting's UUID, saves it to a database and sends it to participants:

```javascript
webhooks.on('meeting.ended', async (meeting) => {
  await delay(60000); // Processing time varies
  const summary = await getMeetingSummary(meeting.uuid);
  await saveSummaryToDatabase(summary);
  await sendSummaryToParticipants(meeting.participants, summary);
});
```

The helper `getMeetingSummary` calls `GET /v2/meetings/{meetingUUID}/meeting_summary`.